`granted_at` is both the timestamp on a plugin share and the sort key of the shares list in the Claude Enterprise Plugins API. `GET /v1/organizations/plugins/{plugin_id}/shares` orders a member-owned plugin's shares by this field in descending order, so the newest comes first. The value is the time the share was given, with one exception: if the owner later changes the share in claude.ai, `granted_at` becomes the time of that change.